A mobile developer needs to send a file from his app to Zoom, sometimes to bring it in as a document and sometimes to attach it, and he is looking for two different calls. The Zoom Docs API has only one operation under its File Uploads tag, and it serves both purposes:

```
POST https://api.zoom.us/v2/docs/file_uploads
```

The Zoom plugin's reference in Anthropic's knowledge-work-plugins repository summarizes it as "Create file upload for docs import or attachments" and gives its operation ID as `Uploadfilefordocsimportorattachments`. The path is spelled with an underscore, `file_uploads`, and contains no placeholder. Creating a new file by import is a different operation, POST `/docs/imports`. He confirms the exact scopes for the upload on its Zoom API Hub operation page before implementing it.